**Building a summarize command for an MCP server**

To give users a summarize command, a Model Context Protocol (MCP) server defines a prompt, a message template filled in with arguments. In Python's fastmcp, a decorated function returns the message string, as the `build-mcp-server` skill in the `mcp-server-dev` plugin shows:

```python
@mcp.prompt
def summarize(text: str, max_words: str = "100") -> str:
    """Generate a concise summary of the given text."""
    return f"Summarize in {max_words} words:\n\n{text}"
```

The TypeScript SDK version supplies a name, then `title`, `description` and an `argsSchema` like `{ text: z.string(), max_words: z.string().optional() }`, then a handler returning a `messages` array whose entry has `role: "user"` and `content` of `type: "text"`. All of it is passed to `server.registerPrompt`.